**Update Deployment URL on Google Cloud (Anthropic managed)**

*I tried tacking `/v1/deployments/{deployment_id}` straight onto `claude.googleapis.com` to change a Managed Agents deployment, since that's the path on api.anthropic.com. Is that the right shape?*

Not quite, because a prefix comes before the API path. On Google Cloud (Anthropic managed), the beta Update Deployment endpoint is a POST to:

```
https://claude.googleapis.com/v1/projects/$ANTHROPIC_GOOGLE_CLOUD_PROJECT/locations/global/workspaces/$ANTHROPIC_GOOGLE_CLOUD_WORKSPACE_ID/invoke/v1/deployments/$DEPLOYMENT_ID
```

Read it in order: your Google Cloud project, the `global` location, your workspace ID, then `/invoke`, and finally the API path `/v1/deployments/{deployment_id}`. That means `/v1` appears twice, once directly after the host and once after `/invoke`. The last segment is the unique identifier of the deployment, the configured agent instance being updated.